**Decision Guide: When the Carbone Skill Fits a Task**

The Carbone Skill, a listing in the Claude plugin marketplace, is the official reference for the Carbone declarative templating language. The questions below match common needs to what the listing claims.

**Is the target format supported?** The listing names DOCX, XLSX, PPTX, ODT, ODS, HTML, Markdown and PDF as the supported output formats. For any of them, it says that Claude, once the skill is installed, can either design a Carbone template from scratch or place correct Carbone tags into a generated document.

**Does the template need more than simple tags?** The listing credits the skill with an understanding of formatter chaining, conditional show/hide blocks, two-row loop declarations and spreadsheet formula placement. Enterprise features such as aggregation functions are on that list too.

**Is there a worry about the wrong syntax appearing?** Mustache and Handlebars are other templating languages. The listing states that the skill "ensures Claude never invents or confuses Carbone syntax with other templating languages like Mustache or Handlebars." That assurance is the listing's own claim.

**Must the template be rendered as well as written?** Rendering comes with a condition: the Carbone Skill has to be paired with the Carbone MCP server. With that pairing in place, Claude can also render templates through the Carbone API.